**`--debug` and the EFS setup commands**

`--debug` shouldn't be added to any command while you investigate a failed CloudFormation deploy for Enterprise Frontier Safeguards (EFS, in beta) customer-owned storage, because debug output can include your AWS session token. To find the reason for the failure, run the two read-only commands that the **Create in AWS** step shows below the deploy command, or open the stack's **Events** tab in the AWS CloudFormation console. When the cause stays unclear, send all of the output to your Anthropic account team.